A developer who wants one small runnable example per Claude developer platform feature can find six of them in Anthropic's Code with Claude workshop materials. They run from `01_code_execution.py` (code execution plus the Files API) through `02_programmatic_tools.py`, `03_tool_search.py`, `04_advisor.py` and `05_effort.py` to `06_memory.py` (the memory tool plus context editing). The set is called "Building blocks: a code-along" and lives in the `building-blocks` folder of `anthropics/cwc-workshops` on GitHub. It is labeled "Not maintained and not accepting contributions."